Tidying the code of a greeting-card generator, a developer moves the line that collects streamed text inside the branch for text fragments, reasoning that other events are irrelevant. She also passes the wrong ID when asking for the verse written so far.

Both edits depart from how live previews work in Managed Agents with the Go SDK. The beta type `anthropic.BetaManagedAgentsEventAccumulator` has two methods with different timing. `Accumulate` receives every streamed event, regardless of type, so it sits above any branching. `AgentMessageText` is called on an `event_delta`, takes that event's `EventID`, and returns all the text gathered up to that point.

```go
var acc anthropic.BetaManagedAgentsEventAccumulator
for stream.Next() {
    event := stream.Current()
    acc.Accumulate(event) // every event
    if event.Type == "event_delta" {
        verse := acc.AgentMessageText(event.EventID)
        fmt.Println(verse)
    }
}
```

The stream must have been opened with `EventDeltas: []anthropic.BetaManagedAgentsDeltaType{"agent.message"}`, which requests the message fragments.